**Where should shutdown logic live in a Python async tool loop?**

*New to async tools on the Claude Messages API. I only clean up when the loop exits normally, and I suspect that's not enough.*

It isn't, because a failed request or an error during a wait also stops the loop. Anthropic's example Python loop puts its cleanup in a `finally` block, which runs whenever the loop stops. The block does three things:

1. It adds to `messages` the final results that the loop didn't send.
2. It stops the work of each running call.
3. It ends each running call with a `failed` result in `messages`.

Steps 2 and 3 are both needed. The `failed` result doesn't stop the work, and without that result, the call still says `running` the next time the conversation is sent.